**We'd like to standardize on the 5.6 models in Microsoft Foundry hosted on Azure. Will cheaper retries after refusals work for the Opus and the Sonnet?**

Only the Sonnet is listed. On Microsoft Foundry (hosted on Azure), fallback credit covers Claude Sonnet 5.6, and Claude Opus 5.6 isn't on the list. Fallback credit is the beta Messages API feature that lets you retry a refused request on another model without paying to cache the conversation twice.

If you want an Opus model with the credit on that offering, the listed ones are Claude Opus 5.5 and Claude Opus 5. Claude Opus 5.6 does appear for Microsoft Foundry (hosted on Anthropic) and for the Claude API.